**Questions Owners Ask About lead-triage**

These answers cover the lead-triage skill, one of the skills in Anthropic's Small Business plugin in the GitHub repository anthropics/knowledge-work-plugins. The skill scores HubSpot leads, and part of each score is company fit, a 0–25 measure of how well a lead's company matches an ideal customer profile (ICP).

*What profile is used when the owner has never described one?*
A default fills in. It accepts any industry and sets the company size at 1–50 employees.

*Can the owner change the profile in the middle of a conversation?*
Yes. An ICP stated at runtime overrides the default. Saying "focus on SaaS, 10–100 employees" narrows the industry to SaaS and changes the size range, so a 75-person company that fell outside the default range now matches on size.

*Does the custom profile carry over to later sessions?*
No. The skill instructs Claude to apply a runtime ICP for that session only.

*Why might every lead end up with the same score?*
The skill's HubSpot scoring reference warns that this happens in a CRM with no logged engagement. Its illustration is ten leads with ten identical composites of 0.

*Why not sort those leads by score anyway?*
Identical scores have no meaningful order, so sorting them produces an arbitrary sequence. The reference takes the position that offering such a sequence as a priority list is worse than saying nothing, and it has Claude check for flat scores before showing any ranked list.